While drafting his first example for Anthropic's notebook collection, a computer science student named Diego pastes his secret credential straight into a code cell. He then realizes that the notebook will be shared, and he wants to know where the credential belongs.

The CONTRIBUTING.md of the Claude Cookbooks (anthropics/claude-cookbooks) answers in two parts. For local setup, Diego copies the example environment file and adds his Claude API key to the copy:

```bash
cp .env.example .env
# Edit .env and add your Claude API key
```

Inside a notebook, the key should be read from an environment variable, which is a named value supplied from outside the code:

```python
import os
api_key = os.environ.get("ANTHROPIC_API_KEY")
```

This fits the guide's security rules, which say never to commit API keys or secrets. Diego removes the pasted key and uses the `os.environ.get` line.